A home-renovation estimator built on the Claude API is getting a runbook for the day Anthropic asks the team to look into some of its traffic. The author pictures an email thread and isn't sure what finishes the exchange.

On Claude Platform, that request is a Safety Case, part of Enterprise Frontier Safeguards. It asks your team to investigate a set of messages, and it runs through your Case bucket:

1. Anthropic writes the case as a JSON file, with a Transcript file for each message that it has a copy of.
2. Your team investigates and writes a response file to the same bucket.
3. Anthropic closes the case.

The runbook should also note that Enterprise Frontier Safeguards is in beta. It's available under your agreement with Anthropic, such as the Internal use only terms, the Commercial Terms of Service and the Service Specific Terms.